Ines, a data engineer, starts a long refactoring job with Claude Code on her workstation and then has to leave for a meeting in another building. She currently walks back between meetings to see whether the session needs her.

The fitting capability is Claude Code remote control, one of the permissions in custom roles on Claude Enterprise plans. It lets members control Claude Code sessions running on their own computer from claude.ai/code or Claude Mobile. It requires the Claude Code cloud sessions capability, even though the session she controls runs on her own machine. Her administrator therefore needs to make sure her custom roles grant both remote control and cloud sessions, which are set in Organization settings > Roles. Her member role must be "Custom" for those roles to apply, and the features must be enabled at the organization level.